**Giving an Enterprise team documents, decks and designs early**

Rosalind owns her logistics company's Claude Enterprise organization. In September 2026, her sales lead asks why a friend on a Pro plan can build presentations inside Claude while his own team can't find the option.

The tools he wants are Claude Docs, Claude Slides, and Claude Design. All three are available on Free, Pro, Max, Ultra, Team, and Enterprise plans, but Enterprise follows its own timeline: there, they turn on by default on October 15, 2026.

Rosalind doesn't have to wait for that date. As an owner, she can turn them on beforehand in **Organization settings > Artifacts**, at claude.ai/admin-settings/artifacts. If she leaves the setting alone, the three tools turn on by default on October 15, 2026. Her team edits what it makes in Claude on the web or Claude Desktop.